**If my Claude key isn't pinned to a single workspace, how does the API know which workspace a call belongs to?**

You tell it on every call. Personal and service account Developer API keys have one of two scopes: one workspace or the organization. An organization-scoped key works in several workspaces, so each Claude API request must name one in the `anthropic-workspace-id` header:

```http
POST /v1/messages
Authorization: Bearer YOUR_API_KEY
anthropic-version: 2026-10-21
anthropic-workspace-id: YOUR_WORKSPACE_ID
content-type: application/json
```

A key scoped to one workspace works only there, and its requests can omit that header. If they do send it, it must name the key's own workspace. Leave the header out of Admin API requests, which refuse it.